**Q: What happens if my provisioning script runs `slack_channels.create` on a channel that was set up earlier? Does it wipe everything?**

It doesn't wipe everything, but it can overwrite. In the Claude Tag API (beta, for Claude Enterprise organizations managing Claude in Slack), a create request for an already set-up channel replaces the settings included in the request and leaves the rest as they were.

Consider this Python SDK call:

```python
channel = client.beta.organization.claude_tag.slack_channels.create(
    slack={"workspace_id": "T01ABCD2EFG", "channel_id": "C05HJKL6MNP"},
    settings={"instructions": "Answer in the language of the question."},
)
```

Any instructions the channel stored before are replaced by the new text. Values it stored for other settings, such as `model` or `reply_mode`, are kept. Send only the settings you intend to overwrite.